The header `anthropic-beta: ce-connectors-2026-09-16` is required on every call to Approve Connector Request, the beta Connectors API endpoint with which a Claude Enterprise organization approves members' requests for a directory connector. Leaving it out produces a `404`, the same response as for an endpoint that does not exist.

```http
POST /v1/organizations/connector_requests/{directory_connector_id}/approve
anthropic-beta: ce-connectors-2026-09-16
```